**I've wired up plenty of REST APIs, so I assumed changing a vault in Claude's beta Vaults API would be a PUT or PATCH on the vault's URL. Is that how it works?**

No, the update operation uses POST. In the Claude API's beta Vaults API, the path for a single vault is `/v1/vaults/{vault_id}`, with `{vault_id}` standing for the vault's identifier. Retrieving the vault is a GET on that path, and updating it is a POST on the same path:

```
GET /v1/vaults/{vault_id}
POST /v1/vaults/{vault_id}
```

Take care not to confuse the update with vault creation, which is also a POST but goes to `/v1/vaults` with no ID in the path.